A university administrator has an Excel workbook with thirty sheets of enrollment records. He types one long request: clean everything, add totals, and rebuild the summary. Excel slows to a crawl, although only two of the sheets matter for his report.

Claude for M365 works inside the Office app, so two habits help him here. The first is to give Claude only what the task needs. He can name the sheet and range in his request, or copy the two relevant sheets into a new workbook and work there.

The second is to ask for large changes one step at a time. Instead of a single big job, he sends smaller requests: clean the named range, then add the totals, then rebuild the summary.